A developer on an event-ticketing dashboard has installed a provider's package for operating a browser and created its object. Now he is stuck on how to give it to Claude, and he has started hand-writing a tool definition to wrap it.

With the browser toolset in the Anthropic Python and TypeScript SDKs (beta), that object is the driver, and the instance itself is the entry in `tools`. He passes it straight to the tool runner, which runs the agentic loop. In Python, with `client = Anthropic()` and `browser` as the driver instance:

```python
runner = client.beta.messages.tool_runner(
    model="claude-opus-5-6",
    max_tokens=1024,
    tools=[browser],
    messages=[
        {"role": "user", "content": "Open example.com and tell me its heading."}
    ],
)
```

The TypeScript equivalent is `tools: [browser]` inside the object given to `client.beta.messages.toolRunner`. He closes the driver himself once he is finished with it.